**Where strict rules go in Claude Code**

A rule that Claude must obey to the letter needs the right home in Claude Code. Version 2.1.348, dated December 15, 2026, stopped framing the auto memory file `MEMORY.md` as instructions to follow exactly, so a hard requirement stored there no longer reached Claude with that framing. The file named for strict rules in that release was `CLAUDE.md`.